Developers who send Messages API requests through a cloud provider's platform can still have Claude reason before it replies, whichever model they call. This reasoning, named thinking, is offered for all models over the Messages API on Microsoft Foundry, on Claude Models on Google Cloud (Google managed), and on both Amazon Bedrock and Amazon Bedrock (bedrock-runtime). For this group of platforms, the thinking availability list names the Messages API alone and does not include Managed Agents.